**Sandbox image requirements for memory: a writable `/mnt/memory`**

The sandbox image, in the sandbox-per-session pattern for Claude Managed Agents self-hosted environments (beta), must offer a writable `/mnt/memory`. That pattern gives each session a sandbox of its own, and the worker downloads memory stores under this directory. A bind mount of the memory directories to the host isn't needed, since the store holds the lasting copy of every memory.